The tradeoff levers for Claude API cost are budgets, effort, model choice and multi-model architectures. They are called tradeoffs because they exchange cost for intelligence: each of the four changes what the model can do. That sets them apart from free wins such as prompt caching, which reduce spend and leave output quality alone. Pushing a tradeoff lever too far costs quality.